The `root-cause-capa` skill in the Claude for Manufacturing plugin loads four of its own reference files at set steps. `reference/time-alignment.md` is always loaded at Step 1, the highest-risk step. `reference/pattern-checks.md` comes in at Step 2 and covers the four computed checks and how to report them. `reference/8d-and-candidates.md` serves Steps 3 to 5 with causal chains, ranking and the eight disciplines. `reference/redaction.md` is loaded at Step 7 for what comes out, what must stay, and the redaction diff.